**Open pull requests after Claude Approvals is enforced**

Claude Approvals doesn't immediately update every open GitHub pull request when `mode: observe` is deleted from its policy file. An open pull request can keep a check that GitHub counts as passing until Approvals is rerun on it. For that reason, keep open pull requests out of the merge queue until each has been rerun. Approvals later evaluates some of the pull requests that weren't rerun, and those evaluations can start billed runs.